A product manager may be holding a stack of interview notes, survey responses or support tickets with no clear picture yet. That person might need themes pulled out and findings ranked by how often they occur and how much they matter, or might want raw feedback converted into recommendations for the roadmap. These are the stated use cases for synthesize-research, a skill in the product-management plugin of Anthropic's anthropics/knowledge-work-plugins repository on GitHub.